`user.tool_confirmation`, `user.tool_result`, `user.custom_tool_result` and `user.interrupt` make up the settle events in Claude Managed Agents. While a session is paused at its budget cap, these four types are all it will accept. An event that would start new work is rejected with a 400 error, and the error names the accepted list. `user.message` falls in the rejected group. Acceptance does not mean resumption: no event restarts a session paused at its cap.